**Getting agent runs on Claude Platform to end sooner**

If an agent takes too long and a few points of score are an acceptable price, a developer can state to the model that time matters and let it see the elapsed time. Anthropic's internal tests recorded time reductions between 7% and 47% this way; the range is directional, so measure on your own workload. This technique is the elapsed-time clock, one of the levers that give up some quality.